**I'm fairly new to this. My agent's conversations get really long and I send a lot of screenshots and PDFs, so I've been cutting old turns out before each call. Does the bigger size limit on the Claude API help with that?**

It can. Requests to the Messages API and the Token Counting API can now be up to 128 MB on the native Claude API, where the limit used to be 32 MB. Anthropic says this makes long agent conversations, and requests carrying many images or documents, less likely to need trimming before they're sent. Note the wording: less likely, not never. A request that grows past 128 MB still exceeds the limit.